`items.resources.github_repository` describes a GitHub repository attached to a deployment's sessions in the `anthropic_beta_deployments` data source of the Anthropic Terraform provider. Its three read-only attributes are `url`, the GitHub URL of the repository; `mount_path`, the mount path in the container; and `checkout`, the branch or commit to check out. `checkout` defaults to the repository's default branch, and `mount_path` defaults to:

```
/workspace/<repo-name>
```